Vinyl collectors ask a record-valuation app about rare pressings, and the app lists the pages its assistant found. The list crashes on some entries because the developer's data class treats every field as a non-empty, readable string.

In a streamed Claude Messages API response, each entry in a `web_search_tool_result` block is an object of type `web_search_result` with four more fields: `title`, `url`, `encrypted_content` and `page_age`. Anthropic's weather example on `claude-opus-5-6` contains this one:

```json
{"type":"web_search_result","title":"Weather in New York City in May 2025 (New York) - detailed Weather Forecast for a month","url":"https://world-weather.info/forecast/usa/new_york/may-2025/","encrypted_content":"Ev0DCioIAxgCIiQ3NmU4ZmI4OC1k...","page_age":null}
```

Here `page_age` is `null`, so the class has to allow a missing value. The `encrypted_content` value is an encoded string and makes a poor preview. For its link list, the app can display `title` and point it at `url`.